# The Description-Discernment Loop

Claude Academy's course "AI Fluency for K-12 Educators" contains a lesson titled "Creating high quality AI outputs in your teaching practice". The lesson builds two skills. Teachers use Description to guide AI in creating differentiated instructional materials, meaning materials adapted to a range of learners. They use Discernment to evaluate AI-generated materials for accuracy, reading level and alignment to their learning objectives.

**Description** is the work of communicating a vision so that the model can act on it. A teacher says what good looks like, using clear and specific prompting to turn an idea into terms the model can work with.

**Discernment** is the work of judging what came back. The teacher weighs the quality, relevance and bias of the response and carries that judgment forward, so that the next prompt is sharper than the one before.

The course presents fluent AI use as a tight loop that joins the two skills:

1. The person describes what they want.
2. The model responds.
3. The person discerns what is useful in the response.
4. The person describes again, more sharply this time.

Repetition is part of the method. A first prompt rarely gets the result right, and each response teaches the person something to use in refining the request. A draft that turns out too hard for the intended readers, for example, is a Discernment finding about reading level. Telling the model about that gap in the next prompt is Description again, and the new draft starts another round of judgment.